Vuetify MCP has a group of tools for Vuetify Bins, vtfy.link short URLs and Playground demos:

```
create_vuetify_bin
create_vuetify_link
create_vuetify_playground
get_all_bins
get_all_links
get_all_playgrounds
get_bin
get_playground
```

The server, which is Vuetify's official hosted Model Context Protocol server, also has a `create_bug_report` tool. Creating or updating bins, Playground demos and short URLs uses Vuetify One OAuth, not a pasted API key.